A service account, in the Claude API, is a named non-human identity within the caller's organization. One might carry the name `ci-deploy-bot`, for example. The API represents it as a `ServiceAccount` object with an ID beginning `svac_`, and the Get Service Account endpoint (`GET /v1/organizations/service_accounts/{service_account_id}`) returns that object to callers who hold an OAuth access token with the `org:admin` scope. Admin API keys are not accepted there.